Detecting that a stronger Claude model at lower effort costs less per task requires an eval. A project that has one, and uses it in a hillclimb loop of measured keep-or-revert changes, can test pairings of model and effort near the start. A project lacking one is blind to that case. It should first apply the changes that do not cap intelligence, such as prompt caching, and leave the riskiest change, model selection, for the end.